An issue-triage agent reaches a bug tracker through an MCP server and also uses a container. Since the conversation now lives on the server between turns, the developer dropped the connection details after the first request. The tracker's access token also gets refreshed during long runs.

With message threads, the beta Claude API feature that lets later turns send only new messages (header `message-threads-2026-08-12`), the API does not store MCP server URLs, MCP authorization tokens, or the container `id`. The agent has to include `mcp_servers` and `container` on every request that uses them, continue requests included.

Token refresh is allowed: an MCP authorization token can change from one request to the next. The rest of `mcp_servers`, and the `skills` in `container`, are fixed fields that must match the create request, or the API returns a 400 error with the code `thread_fingerprint_mismatch`.